# Worked Example: Reviewing a Vague Skill Draft

Suppose a draft skill for Claude has the description "Helps with projects." and a single instruction, "Validate the data before proceeding." Both lines are bad examples in Anthropic's "The Complete Guide to Building Skills for Claude", so a review can follow the guide closely.

**The description.** This field sits in the YAML frontmatter at the top of SKILL.md, the skill's main file. The guide labels "Helps with projects." too vague. Two tempting kinds of rewrite fail as well. "Creates sophisticated multi-page documentation systems." is faulted for missing triggers, and "Implements the Project entity model with hierarchical relationships." is too technical and has no user triggers. A model to imitate is the sample that the guide calls "specific and actionable":

```yaml
description: Analyzes Figma design files and generates developer handoff documentation. Use when user uploads .fig files, asks for "design specs", "component documentation", or "design-to-code handoff".
```

That line states the function, names the relevant file type and quotes phrases that users might say.

**The instruction.** "Validate the data before proceeding." names no command and says nothing about failure. The guide's good version tells the reader to run `python scripts/validate.py --input {filename}` to check the data format. It then lists common reasons that validation fails, each with a fix: missing required fields are added to the CSV, and invalid date formats are replaced with YYYY-MM-DD.

**The rest of the review.** Being specific and actionable is the first of four best practices that the guide sets for instructions. The reviewer checks the other three next: whether the draft includes error handling, whether it references bundled resources clearly, and whether it uses progressive disclosure, which keeps detailed documentation out of SKILL.md and in linked files.